Chat on a HIPAA-ready Claude Enterprise plan is an Eligible Service, meaning a configuration covered under Anthropic's Business Associate Agreement (BAA). Chat operates with standard retention, so it can access Covered Models, the models such as Claude Fable 5 that require 30-day data retention, with no configuration change. The organization must have signed the BAA and activated HIPAA readiness on its Enterprise plan for this coverage to apply.